**`notifications` in the Linear GraphQL API**

`notifications(filter, first)` is the Linear GraphQL query that returns the inbox of the authenticated user, meaning whoever owns the API key or token on the request. The API reference in the `linear-api` skill of Anthropic's claude-tag-plugins repository lists six fields on the `IssueNotification` type: `type`, `readAt`, `snoozedUntilAt`, `issue`, `comment` and `actor`. The query accepts a `filter` argument and a `first` argument, which sets the page size.

```graphql
notifications(filter, first)
```